Everything looks green on the Linux host at a veterinary clinic chain: containers are up, the tunnel client's log shows `relay authenticated`, and an Owner has added the appointment-book MCP server as a custom connector in claude.ai. The engineer still has no evidence that a receptionist could get an answer out of it.

For an MCP tunnel in Claude Enterprise deployed with Docker Compose, that evidence comes from a real tool call. The `relay authenticated` message only confirms that Anthropic accepted the connect token; only a tool call proves that the domain and certificate are correct. So the engineer asks a member of the organization to open their connector settings in claude.ai, find the custom connector, and click **Connect** to sign in. The member then asks Claude to use one of the connector's tools, such as looking up tomorrow's appointments. The engineer checks the stack's proxy log for the result.